**Flaky test: sometimes zero outputs, then they show up**

*My integration test waits for a Claude Managed Agents session to finish its turn and asserts that the report exists. It fails now and then, yet a manual check later finds the file. Did the agent write it late?*

Indexing lag is a likely cause. After the `session.status_idle` event, files written to `/mnt/session/outputs/` take roughly 1-3 seconds to appear in `files.list`. A list call fired immediately on that event can come back empty even though the agent has written the file.

Have the test retry the `scope_id`-filtered list once or twice before failing. If it stays empty, confirm that the `write` tool or `bash` is enabled and that the agent wrote to `/mnt/session/outputs/`.